**Is it true the Claude Code team once wrote a six-month roadmap that went stale halfway through?**

Yes. Fiona Fung, Director of Engineering for Claude Code and Claude Cowork, told this story at Code w/ Claude SF 2026. When she first joined the Claude Code team, the team wrote what she called "a pretty good six month roadmap." By month three it was out of date, and she put the cause on Claude Code itself: so many things had changed because of it. She used the episode to illustrate the old planning norm, in which teams spent a lot more time pre-planning because coding time was expensive.